Unattended jobs on Claude Platform, such as backfills and scheduled runs, are usually candidates for the 50% discount that asynchronous batch processing provides. One exclusion has to be checked before counting on that saving: how the job runs. If it runs as a Managed Agents session, batch processing is not available to it, and the discount does not apply.